Fable and Mythos models both appear among those supporting the Claude API code execution tool, the sandbox for Bash commands and file operations. The Fable IDs are `claude-fable-5-2`, `claude-fable-5-1` and `claude-fable-5`. The Mythos IDs are `claude-mythos-5-2`, `claude-mythos-5-1`, `claude-mythos-5` and `claude-mythos-preview`. Claude Mythos Preview comes with a platform condition: code execution for it is supported on the Claude API and Microsoft Foundry.